**I thought 10K Advisors was purely a Salesforce shop. Is that right?**

Not entirely. On the Claude Marketplace service partners page, 10K Advisors, which also goes by 10K, describes itself as a consultancy for both Claude and Salesforce. It was founded in 2016 and holds the Select tier among the service partners listed there. The firm says it helps companies "turn AI from promise into production," and it backs that claim by pointing to a decade of enterprise delivery.